Scrolling through the logs of a Java chess-tournament organizer, a developer finds a whole Claude reply printed inside one error line. The catch block had written out the error message unchanged.

This is intended behavior in the Claude Java SDK. With structured outputs, the SDK converts Claude's JSON response into an instance of a Java class. If that conversion hits an error, the message includes the JSON response, which lets the developer diagnose the failure from the actual data.

The consequence is that logging the error also logs the response. Pairing tables and round numbers may be harmless, but the same logging habit can expose sensitive information in an application whose responses might contain any. In that case there are two options: avoid logging it directly, or redact the sensitive details from the error message before writing it anywhere.